Imagine a round of a Claude eval hill-climb that posts the highest train score yet while its test score falls short of an earlier round's. The earlier round keeps its place as the strongest variant, because the `/claude-api hillclimb` loop judges variants by test score and not by train score. The new round is still counted, as the round number in the state file moves forward each round. The field that stays put is `best` in `_state.json`.